A new hire at a bicycle-rental company receives a file ID in chat from a teammate and tries to reuse that pricing sheet in her own agent session. She can't reach it, although her own uploads work fine. She suspects a broken deployment.

Her role explains it. The company runs a self-hosted Claude Managed Agents server with the Files API, which is in preview there and requires the `self-hosted-files-2026-12-09` beta. People with the `developer` or `user` role reach exactly two sets of files: their own uploads, and the files of sessions that they can read. A teammate's upload that belongs to no session she can read falls outside both sets, even when she knows its ID.

She can upload her own copy of the sheet and use the new ID. Only administrators and the server API key reach every file.